An export that needs the tags on each claude.ai project cannot get them from the Compliance API's List projects response, which leaves tags out. Each project has to be fetched individually. Expect an object every time: a deleted project, or one whose Claude Enterprise organization isn't eligible for tags, gives `{}` and never `null`. Unreadable tags produce a 503 error for the request instead of an empty value. The key-value pairs arrive in the `tags` object of Get project details.